**Retries exhausted on a Compliance API request during our attestation sync. Keep hammering, or give up? And what if the outage lasts all night?**

Give up on that run. When a request in a scheduled read of Security posture activities still fails after the retries prescribed for Compliance API errors, end the run. The next one reads its entire 4-hour look-back window from the Activity Feed again, and deduplicating on `id` discards whatever you had already stored.

An all-night outage outlasts that window. If runs fail or stop for longer than 4 hours, the missed activities are read by the next daily re-read, which is the same loop run once a day with a 15-day look-back window.